Every thirty messages, a home-renovation advisor condenses the early part of the chat with its own Python function, then resends that recap followed by the last four turns. The app runs on Claude Fable 5.1 and sends thinking blocks back. The thinking in those four turns now fails.

The cause is the prefix check. Claude models with preserved thinking check each earlier thinking block against the conversation that produced it. The app's recap replaced the messages that the thinking came after, so the match is gone. This holds wherever the prefix check runs, whether or not the app uses on-demand compaction.

To keep the thinking, have the Claude API write the summary, since the check accepts that swap. Send `compaction={"type": "summarize"}` with the `compact-2026-09-04` beta header, on a model with preserved thinking. Then resend the kept turns unchanged directly after the returned block, and leave `system` and `tools` the same. The feature is in beta.